Auto mode in Claude Desktop on 3P with Microsoft Foundry relies on a safety check that reviews Claude's actions and blocks the ones it judges risky. Sessions ask the model provider to perform that review. Each request that asks for the review describes the session to the provider, including details such as folder paths and a user name.